**Continuing an earlier conversation from a session store**

A follow-up prompt such as "Summarize what those files do" needs the context of the call that listed the files. In the Claude Agent SDK, a second `query()` gets that full context when it is given two things: the session store used before (the `SessionStore` object holding the mirrored transcript) and the earlier session's ID. The transcript is then read from the store rather than from local disk, so long as the working directory matches the first run's. The ID goes in the `resume` option: `options: { sessionStore: store, resume: sessionId }` in TypeScript, or as follows in Python.

```python
async for message in query(
    prompt="Summarize what those files do",
    options=ClaudeAgentOptions(session_store=store, resume=session_id),
):
    if isinstance(message, ResultMessage) and message.subtype == "success":
        print(message.result)
```